**If we postpone enabling the Compliance API, do we lose anything?**

*I read that the Activity Feed holds 6 years, so I figured we could switch it on next quarter and query the past then.*

You would lose that quarter. Six years is how long the Activity Feed retains events that it recorded, and recording starts when the Compliance API is first enabled for your organization. Earlier activity is not backfilled. Once recording is on, a new event becomes queryable within 1 minute of occurring.

One category behaves differently. For organizations enrolled in Access Transparency, Access Transparency events are recorded even while the Compliance API is off, so the feed may contain some that predate first enablement.